Two customer-held buckets for Claude's Enterprise Frontier Safeguards (EFS) need two working directories, each holding the Terraform setup file and no other file. In each one, sign in with credentials for the AWS account that will own that bucket, leave the file exactly as it came, and read every plan before you approve the apply. The tooling must be Terraform 1.5 or newer together with the `hashicorp/aws` provider in the range `>= 5.0, <= 6.75.0`; a provider outside that range has to be tested first. These rules apply to `customer-bucket-setup.tf`, the Amazon S3 setup for EFS.